A software developer at an insurer needs to find one structured file holding everything the intake review learned about a case, so she can inspect it after a run.

The Prior Authorization Review skill in the anthropics/healthcare repository produces such a file at Step 8 of its Intake & Assessment subskill. The step writes a consolidated assessment waypoint to `waypoints/assessment.json`. The file opens with three fields:

```json
"request_id": "...",
"created": "ISO datetime",
"status": "assessment_complete",
```

Five sections follow. `request` holds the member, service and provider. `clinical` holds the chief complaint, key findings, prior treatments and extraction confidence. `policy` describes the coverage policy, `criteria_evaluation` lists the result for each criterion, and `recommendation` holds the proposed decision. Because the structure is consolidated, she can read the request, the evidence and the outcome from this single file.